**Update checks that go to releases.claude.com**

A network engineer at a hotel group sees Claude Desktop contacting `releases.claude.com` for updates, although `updateViaUpdatesHost` is off in the managed configuration. He suspects that the profile didn't apply.

The behavior is expected from Claude Desktop v3.6556.1 (2026-10-22). That release made update checks use `releases.claude.com`, whatever `updateViaUpdatesHost` says, where two conditions hold: `bootstrapUrl` is on `config.claude.com`, and `bootstrapEnabled` is not off. The hotel group's devices meet both conditions, so the key's value doesn't change the host.

Earlier releases use `releases.claude.com` only with `updateViaUpdatesHost` on, which explains why his older machines behave differently. He checks each device's version and makes sure that the updated ones can reach `releases.claude.com`.